A connection pooler that's still attached to your database can stop a Kubernetes restore of self-hosted Claude Managed Agents partway through the swap. The swap renames the current database to `<database>_upgraded` and gives its old name to `<database>_restored`, and a rename can fail when its database is in use. The remedy has two parts. First, close the open connections, which PostgreSQL lists in `pg_stat_activity`. Second, rerun every rename statement that failed.